Downloading an entire change history and sifting it in application code is how a greenhouse-monitoring company currently answers the question "what did this one agent run remove?" Its Claude Managed Agents agent keeps crop notes in a memory store, the persistent collection of text files mounted into sessions.

The version list can do the narrowing. Versions are immutable snapshots, one per mutation, and `memory_versions.list` accepts these filters:

- `memory_id` for a single memory
- `operation` for a kind of change (`created`, `modified` or `deleted`)
- `session_id` for a single session
- `api_key_id` for a single API key
- `created_at_gte` and `created_at_lte` for a time range

In Python, one session's changes are listed like this:

```python
for v in client.beta.memory_stores.memory_versions.list(store.id, session_id=session_id):
    print(f"{v.id}: {v.operation}")
```

Memory stores are in public beta (`agent-memory-2026-07-22`, set by the SDK).